A ramp limit is a check on growth that the Claude API applies alongside its rate limits: it caps how quickly an organization's token usage on a model can rise. Because of it, requests can fail with a 429 error after a sharp increase in usage even when the organization is under its input tokens per minute (ITPM) and output tokens per minute (OTPM) limits. A burst of requests within a few seconds can also count as a sharp increase.